**Q: We set `-R` on `Subsystem sftp`, so the server is read-only. That means Claude Code can't change files through a Claude Desktop SSH session, correct?**

No, that option doesn't cover it. `Subsystem sftp` options, such as `-R` for read-only access, are bypassed by any file access that happens outside the SSH server's SFTP service.

A Claude Desktop SSH session runs Claude Code on the remote machine, where it reads and edits files directly instead of through SFTP. Some files that Claude Desktop reads, saves, and transfers also skip the SFTP service. The server's SFTP log misses the same files, so to see what a session actually read or wrote, audit file access on the machine itself, for example with `auditd` on Linux.